**Writing a thin HTTP client for Claude Managed Agents environments. Full endpoint list, please?**

There are six operations:

| Operation | Method | Path |
|---|---|---|
| Create | `POST` | `/v1/environments` |
| List | `GET` | `/v1/environments` |
| Get | `GET` | `/v1/environments/{id}` |
| Update | `POST` | `/v1/environments/{id}` |
| Delete | `DELETE` | `/v1/environments/{id}` |
| Archive | `POST` | `/v1/environments/{id}/archive` |

Get, update and delete share one path and differ only by method, and update is a `POST`. So `POST` does three jobs depending on the path: it creates on the collection, updates on an ID, and archives on `/archive`. List is paginated through `limit` and `page`, delete returns 204, an update affects only new containers, and archive cannot be reversed.